Priya teaches high school debate and uses Claude to draft practice arguments. One evening, a conversation takes a strange turn, and Claude produces a reply that she thinks it should have refused to write. She wants someone at Anthropic to see it, but she isn't sure where such a report belongs.

The place for it is Anthropic's Model Safety Disclosure Program, which runs on HackerOne. Anthropic asks anyone who comes across a model safety issue in Claude, meaning a jailbreak, a prompt injection or a harmful output, to report it there. Priya should first read the program's policy, which explains what is in scope, how to report and what her write-up should contain. Then she can submit through the program on HackerOne. It is a disclosure program, so she should not expect a payment for her report.